A team lead needs one screen of charts for a newly launched service before an afternoon review, and arranging each chart by hand would eat his morning. Grafana Assistant, built by Grafana Labs on Claude, creates entire dashboards with multiple panels from natural language. It selects the visualizations, writes the titles and descriptions, and handles the placement of each panel. Anthropic's Grafana case study noted that these tasks typically require significant time and expertise, and said that tasks like dashboard creation now happen in minutes through natural language conversations. According to the case study, this lets teams focus on interpreting insights and taking action instead of wrestling with query syntax. The team lead describes the dashboard he wants in the assistant's sidebar.